**Doesn't the Claude API tolerate a model ID that's close enough? I typed one from memory and figured it would resolve to the nearest match.**

It won't. An incorrect model ID causes an API error, so treat the ID as an exact string: copy it, and never guess it or assemble it from a pattern. Where a model has an alias, use the alias. For Claude Opus 4.8, that is `claude-opus-4-8`.

If you aren't sure what the current IDs are, the Models API can be queried directly for the latest information. This Python SDK loop prints each ID beside its readable name:

```python
for m in client.models.list():
    print(m.id, "-", m.display_name)
```

Take the `id` value from that output character for character.